`x-api-key` is the wrong header for an OAuth bearer token on the Claude API. A request that carries the token there is rejected with HTTP 401 and the error type `authentication_error`. In raw HTTP calls, meaning requests that you assemble yourself without an SDK, the OAuth token belongs in the `Authorization` header with the `Bearer` prefix:

```
Authorization: Bearer <token>
```